An IT administrator at a mid-sized logistics firm spends much of her day clicking through a console to look after company machines, their updates and the rules that govern them. She would rather state what she wants in an ordinary sentence.

Her firm uses Automox, and the Claude marketplace lists an Automox plugin for this purpose. The plugin is the official Automox MCP server, packaged as a Claude Desktop Extension. It connects Claude to her Automox environment, which is what allows her to talk to the Automox console in natural language. Through that connection she can manage devices, patches and policies by asking. The marketplace listing, at claude.com/marketplace/plugins/automox, has an "Add to Claude" link for getting it.